**Q: My understanding is that Sana from Workday in Claude covers HR and finance self-service for now, with more complex agent work expected later. Have I got that right?**

Yes, that matches the Sana from Workday listing in the Claude marketplace. It says that HR and finance self-service are available today through the connector, which links Claude to Sana and other enabled Workday agents. It also says the connector "is built to support broader agent capabilities over time, including more specialized and multi-step work." So self-service is the part described as available now, while the more specialized and multi-step work is described as something the connector is designed to support over time. In either case, what an organization gets depends on its entitlements and configuration.